Certain Claude Code plugins get installed by executing a command specified by their marketplace, an arrangement known as a `command` source. For these, `claude plugin install` shows the command and waits for your acceptance before it executes anything. In an unattended setup script no person is present to respond, so the acceptance has to be supplied on the command line, and the flag that does this is `--yes`.